**Q: My terminal tabs are full of Claude Code sessions already. Is there somewhere other than my own machine to run a few more?**

Yes, Claude Code has cloud sessions. Beyond the terminal, you can run additional sessions in the cloud from claude.ai/code.

Sessions can also cross between the two places. The `&` command sends a session to the cloud. Going the other way, `claude --teleport` (or `/teleport` from inside a session) continues a cloud session on your machine. You could, for instance, send one session to the cloud with `&`, keep working locally on something else, and teleport the cloud session back later.